# Tool Reference: Comparing the Four Groups in the Meeting.ai Connector for Claude

Seventeen tools come with the Meeting.ai connector in the Claude marketplace. Every name starts with one of four prefixes, which are contacts, drive, meetings and workspace.

**Meetings (10 tools)**
- `meetings_create`
- `meetings_export`
- `meetings_notes`
- `meetings_search`
- `meetings_share`
- `meetings_stop`
- `meetings_tag`
- `meetings_transcript`
- `meetings_transcript_search`
- `meetings_update_notes`

**Drive (3 tools)**
- `drive_rename`
- `drive_search`
- `drive_tag`

**Contacts (2 tools)**
- `contacts_search`
- `contacts_update`

**Workspace (2 tools)**
- `workspace_list`
- `workspace_set_active`

## Patterns across the names

Setting the groups side by side shows which words repeat. "Search" is the most common, occurring in four names: `contacts_search`, `drive_search`, `meetings_search` and `meetings_transcript_search`. Workspace is the only group with no search tool. "Tag" occurs twice, once in the drive group as `drive_tag` and once in the meetings group as `meetings_tag`. "Update" also occurs twice, in `contacts_update` and `meetings_update_notes`.

Within the meetings group, two names mention transcripts (`meetings_transcript` and `meetings_transcript_search`) and two mention notes (`meetings_notes` and `meetings_update_notes`). The word "rename" appears only in `drive_rename`, and "list" appears only in `workspace_list`.

By size, the ten meeting tools outnumber the seven tools of the other three groups combined.